The memory tool, named `memory` in Claude API requests to `/v1/messages`, uses client-side memory storage. Since the storage is on your side, you decide how long the stored data is retained. The tool is eligible for legacy zero data retention (Legacy ZDR), for Enterprise Frontier Safeguards zero data retention (EFS ZDR, which is in beta) and for HIPAA readiness.